A two-person company runs inventory agents for bicycle shops. Hearing that their Claude model will be retired, one founder assumes a managed service will roll everything forward.

Claude Managed Agents (beta) does no such upgrade. The founders make the changes themselves, before the retirement date on the Model deprecations page. Four things need attention:

- Agents that use the model directly or as an advisor (a second model the agent consults): update them and resend the model settings to keep.
- Agents listed by another agent: update the listed one, then point the other's list at the new version.
- Existing sessions: create new ones with the updated agent, since a session can't change its model.
- Scheduled deployments: move them to the new agent version.

Skipping these steps leads to 400 errors on session creation, failed turns, or a deployment that stops starting sessions.